**Remote Control session titles**

The title of a Claude Code Remote Control session, the name shown in the session list on connected devices, is chosen in this order:

1. The name passed to `--name`, `--remote-control` or `/remote-control`.
2. The title set with `/rename`.
3. The last meaningful message in existing conversation history.
4. An auto-generated name like `myhost-graceful-unicorn`, where `myhost` is the machine's hostname or the prefix set with `--remote-control-session-name-prefix`.

This command uses the first option:

```bash
claude remote-control --name "My Project"
```